A head of legal needs two audiences served from one review: her lawyers want the full analysis, while the build team only needs its to-do list in the tracker.

Step 6 of the launch-review skill, in the product-legal plugin of Anthropic's claude-for-legal repository, requires two outputs, and neither is optional. Claude is told to print the privileged launch review memo first. The redacted ticket comment comes second, after a clear divider so the user cannot miss it:

```markdown
---

## SAFE TO POST TO TRACKER (non-privileged)
```

Only the redacted block is pasted to the tracker. The memo is internal legal work product. It stays in the matter file, whether Drive, a DMS or wherever the plugin's CLAUDE.md says review docs go, and is distributed only to people inside the privilege circle. Posting the full memo to a widely shared ticket may waive privilege.